# Decision guide: which ultrareview trust message did you get?

Claude Code's ultrareview needs a trusted folder, one for which you've accepted the workspace trust dialog or answered yes to the trust question. Match the message to choose the fix. For the first four rows, which come from the `claude ultrareview` subcommand, no review started and the exit code is 1.

| Message | Cause | Action |
| :- | :- | :- |
| `No answer in time.` then `Error: Workspace not trusted` | The `Trust <folder>? [y/N]` question waited 5 minutes with no answer | Run `claude ultrareview` again and answer the question |
| `Ultrareview did not start: <folder> is not trusted` | You declined, for example with `n` or Enter | Rerun and answer `y` |
| `Error: Workspace not trusted. This terminal ...` | The terminal gave no row and column count, or is too small for the question and its warnings | Enlarge it or use a terminal that reports its size |
| `Error: Workspace not trusted. <folder> is your home directory` | Trust for the home directory is never saved | Run from a project directory, or append `--trust-workspace` |
| `Ultrareview did not start: "<folder>" is not trusted, and this session started without asking whether you trust it` | Shown inside a session by `/ultrareview` or `/code-review ultra` | Start `claude` in that folder without `IS_DEMO` set, accept the dialog, and run the command in the new session |

For the terminal case, a lasting alternative exists outside your home directory: run `claude` in the folder once and accept the dialog, and later runs there don't ask.

In the home directory case, running `claude` in your home directory first doesn't help. Accept the dialog once in the project directory instead. Reserve `--trust-workspace` for code you trust, since git and Claude Code can then run programs named in the folder's git configuration and project settings.